**One deck to present, one document to mark up**

A museum's education coordinator has two deliverables for a new school program: a short presentation for the board and a written plan that four colleagues must comment on. Her usual routine is to copy chat answers into other apps and email versions around.

Two kinds of Claude artifact (a work product made in the conversation and opened beside the chat) cover these needs. Claude Slides makes a deck. She can present it in Claude, download it as PowerPoint or PDF, or export it to Google Slides. Claude Docs makes a document that her team reads, comments on and edits in place with Claude.

She asks for a deck for the board and a doc for the plan, then edits either one directly or asks Claude for changes. If her museum is on an Enterprise plan, an organization Owner chooses which artifact kinds are on.